**`servers/edit` in the MCP Inspector CLI**

`servers/edit` changes an existing entry in the MCP Inspector's catalog of named servers, chosen with `--server`, without connecting to it. The method can change the entry's target, its `-e` values, `--cwd`, `--header` or `--protocol-era`. It can also turn on `--dpop`, which sender-constrains the server's tokens with DPoP, or rename the entry with `--rename`. With an in-memory secret store, supplying `-e` values or `--rename` is refused.

```bash
mcp-inspector --cli --method servers/edit --server my-server --rename my-renamed-server
```